While tidying up, Bea notices that a logging fix ended up among her website tasks when it belonged with her infrastructure work. She also has a standalone cloud session from yesterday that she wants filed with the infrastructure tasks.

Both groups are Claude Code projects (Projects, in public beta), where Claude runs each task as a thread. The logging fix has to stay where it is: a thread belongs to one project, and Bea can't move or copy it to another project or move it out to stand alone. Merging the two projects isn't possible either.

The standalone session is a different case, because work can be brought into a project. For a chat or cloud session, Bea chooses **Move to project**. Where a session's menu shows **Continue in project** instead, she chooses that.